Systematic adoption matters more than choosing the "right" use case for AI coding agents, on the grounds that organizations reported time gains at close to equal rates across development activities. A related claim is that gains compound when agents are used through the whole development process, so a possible 10-15% improvement in coding speed can grow into meaningful acceleration of whole project timelines. Anthropic makes both arguments in its 2026 State of AI Agents Report.